Before production traffic goes to a newly created Claude Platform on AWS organization, review the rate limits it has. Requests for higher limits are made in the Claude Console. The check matters for migrations from an existing Anthropic organization, because sign-up provisions a new organization, and new organizations begin on the Start tier.